Evidence that a Keycloak realm refuses what it should refuse comes from one place, the deployment log of the session in which a test agent called a tool. For a self-hosted Claude Managed Agents deployment, the administrator produces that evidence four ways: by swapping the `jwt-claim-enforcer` executor's claim name, by altering the **Custom audience mapping** value, by editing the MCP server's URL in the mapper of every scope, and by taking each role in turn off the test user. These four edits make up the realm's configuration-change tests.